IT and enterprise service teams that want employee requests resolved automatically by AI agents are the audience for one of the products on Claude Marketplace. That product is Serval, which its listing calls an AI-native service management platform. Claude powers the platform, and according to the listing, its agents are built specifically for teams doing IT and enterprise service work.